**Why auto-compact's auto value is near 400K on 1M models**

A figure near 400K became the per-model auto setting for auto-compact on most current 1M models in Claude Code 2.1.334, dated December 1, 2026. The change reached `-p` and SDK runs as well. It arrived as a rollout: people using a third-party provider, or running with telemetry off, had it immediately. To view or adjust the size, use `/autocompact` or the row named Auto-compact window, which `/config` gained in the same version.